Before a developer starts deep debugging of a Zoom Meeting SDK Web Client View integration, a short set of preflight checks can be run first, covering the integration surface, credentials, lifecycle order, event handling, cleanup, quick probes and a decision tree for common failures. The Zoom plugin in Anthropic's knowledge-work-plugins repository on GitHub, found under `partner-built/zoom-plugin`, collects these checks in a RUNBOOK.md titled "Meeting SDK Web Client View 5-Minute Preflight Runbook".